When an Etsy seller pastes a review and asks for a response, or wants to thank or answer reviewers, the Claude marketplace plugin Review Replies for Etsy has a skill for the request. The drafts it writes are public replies that use the language of the buyer while keeping the voice of the seller. This skill is listed as reply-to-reviews.